`xhigh` effort and task budgets were two controls for agentic work that Claude Opus 4.7 gained on April 16, 2026, and they differed in their header requirements. The `xhigh` effort level worked with no beta header. Task budgets, which give Claude an advisory token budget for a full agentic loop, launched in beta, and requests using them had to include the `task-budgets-2026-03-13` beta header.